Members who leave a makerspace should lose the tie between its 3D-printer queue and their Claude accounts. The developer needs the exact request, in Python.

With signing in with Claude (a Beta Service that can change and might not suit production), that tie is a sign-in connection, and a POST to the revocation endpoint unlinks it permanently. The JSON body carries the member's newest refresh token as `token`, the app's `client_id`, and client authentication. An app that authenticates with a client assertion sends two fields for that: the fixed `client_assertion_type` and the assertion itself in `client_assertion`.

```python
import os
from pathlib import Path

import httpx

assertion_file = Path(os.environ["CLIENT_ASSERTION_FILE"])

response = httpx.post(
    "https://auth.claude.com/v1/oauth/revoke",
    json={
        "token": os.environ["USER_REFRESH_TOKEN"],
        "client_id": "clid_01ABcDeFgHiJkLmNoPqRsTuV",
        "client_assertion_type": "urn:ietf:params:oauth:client-assertion-type:jwt-bearer",
        "client_assertion": assertion_file.read_text().strip(),
    },
    timeout=10,
)
```

The client ID shown is a placeholder for the app's own.